**I expected an `estrg_` ID for our external storage, but Terraform's Anthropic workspace lookup gave me an S3 ARN. Why?**

That format is expected through Claude Platform on AWS. In the Anthropic Terraform provider's `anthropic_beta_workspace` data source, both `safeguards_storage.external` and `transcripts_storage.external` under `inference_data_privacy` hold a read-only `external_storage_id` string. Ordinarily this External Storage ID starts with `estrg_`. Through Claude Platform on AWS, however, storage whose `provider_config.type` is `aws` has its bucket ARN as its ID instead:

```
arn:<partition>:s3:::<bucket_name>
```

Here `<partition>` is the partition of the bucket's region. Any code that validates the ID by its `estrg_` prefix will reject this form, so allow for both.